**Questions and answers: working in an unfamiliar template with the 3-statement-model skill**

These answers describe what Anthropic's 3-statement-model skill (anthropics/financial-services repository) instructs Claude to do with Excel templates linking an Income Statement (IS), Balance Sheet (BS) and Cash Flow Statement (CF).

**Which cells may be edited?**
Only input cells may be edited, and formulas stay untouched unless they are being replaced intentionally. Font color or cell shading marks the difference. By common convention, blue font means an input, black a formula and green a link to another sheet.

**How is the structure worked out?**
Claude uses Trace Precedents/Dependents (Formulas → Trace Precedents) to see cell relationships and opens Formulas → Name Manager to find named ranges that may control key inputs. It identifies which tabs feed others, such as Assumptions → IS → BS → CF, notes supporting schedules with their linkages, and documents the line items before populating.

**What conventions must new data follow?**
Data must match the template's units, whether thousands, millions or actual values, and respect its existing sign convention. Copied data goes in with Paste Values (Ctrl+Shift+V).

**Is a circular reference warning always a mistake?**
No. It may be intentional for interest calculations. If the template uses iterative calculations, Enable Iterative Calculation must be on.

**Which other formula problems are common?**
The skill names four more. Mixed absolute and relative references give wrong results when copied across periods. Broken links to external files or deleted ranges produce #REF! errors. Early periods before revenue ramps can produce #DIV/0! errors. Formulas can also be inconsistent across projection columns, and Ctrl+\ finds the differences.